Writing the glue between Claude and a library catalog workstation, a developer knows that Claude wants to click or type, but needs to find where to click and which words to enter. With `computer_toolset_20260801`, the computer use toolset on the Claude API, every action is a member tool call, and its arguments sit in the `input` field of the `tool_use` block.

Three examples show how `name` pairs with `input`:

| `name` | `input` |
|---|---|
| `left_click` | `{"coordinate": [512, 742]}` |
| `type` | `{"text": "pictures of cats"}` |
| `screenshot` | `{}` |

The click handler therefore reads `coordinate`, and the typing handler reads `text`. The `screenshot` call in this example arrives with an empty object, so the handler has to accept `{}` as valid. Each of these blocks also carries `"toolset_name": "computer"`.